**To upload a file to Claude Platform over raw HTTP, I was going to base64 it into a JSON body like my other Managed Agents calls. Correct?**

The upload takes a different shape. `POST https://api.anthropic.com/v1/files` is a form request, and the file travels in a form field called `file`. With cURL, `-F` and an `@` before the path do the work:

```bash
curl -X POST https://api.anthropic.com/v1/files \
  -H "x-api-key: $ANTHROPIC_API_KEY" \
  -H "anthropic-version: 2026-10-21" \
  -F "file=@path/to/file.txt"
```

The usual Managed Agents header set includes `Content-Type: application/json`, so don't reuse it here: this request leaves that header out. It also carries no `anthropic-beta` header, only the key and the version.